**Q: I assume that to migrate to Claude I need to write my own export prompts and collect my details over several chats with my old assistant. Is that right?**

No, neither part is needed. For importing memory into Claude, Anthropic provides a ready-made prompt, so you don't have to compose one yourself. Anthropic says of that prompt that it is "written specifically to help you get all of your context in one chat." You copy it, paste it into a conversation with any AI provider, and the aim is for that single conversation to yield your context. The results are what you then paste into Claude's memory settings, which is the second and last step of the import.